**Two ways to set an output shape on the Claude API**

An output shape tells Claude what form its answer takes, so that it stops narrating its way to the answer and writes fewer tokens. The first way to set one is to describe it in the prompt, ideally with an example. The second, and the tightest for an agent, is a final-answer tool: the model calls it to submit its result, and the tool's schema is the output. Either form can remove content that the task needs, so validate the shape on the eval, the test set that measures quality.